The missing `Referer` header on iOS affects only part of an MCP App's traffic in Claude: the requests the app makes directly from the user's device. Examples are loading bundles and images, or calling the developer's own API from client-side code. MCP tool calls take a different path. They are proxied through Claude's backend and egress from Anthropic's published IP ranges, not from the user's device.